**Remove** is the action that takes a plugin you installed out of Cowork. Open the plugin under **Customize > Plugins** and select it there. One exception applies: a plugin marked **This plugin is required by your organization**, which administrators on Team and Enterprise plans can set for everyone, can't be removed.